Creating, editing, and publishing many items of CMS (content management system) content at once, and doing so across locales, is work that website teams can do with Claude. Bulk content management of this kind is among the capabilities named in the Claude Marketplace listing for Webflow, the platform for building, managing, and optimizing websites.